A way to reach Anthropic's Claude API through a Google Cloud project became available, according to an entry in Anthropic's changelog. That entry, tagged with the API account type, stated that Anthropic operates the service while Google Cloud supplies access control and billing. The name Anthropic gave it in the announcement is Claude Models on Google Cloud (Anthropic managed).